The classification guide in Anthropic's claude-cookbooks GitHub repository lives at `capabilities/classification` and is titled "Classification with Claude." It teaches how to use Claude for classification tasks, especially in scenarios with complex business rules and limited training data. The directory has three parts: `guide.ipynb` is the main tutorial notebook, `data/` holds data files for examples and testing, and `evaluation/` holds evaluation scripts that use the Promptfoo tool. Instructions for the evaluation are in `evaluation/README.md`.